Procurement at Rafael's insurance company negotiated its own rates for Claude, yet the cost figures that developers see still follow the public price list. Rafael, who owns the engineering budget, corrects them by hand in every report.

The Claude apps gateway can meter spend at contracted rates instead of USD list price. Its `pricing` block in `gateway.yaml` takes a `multiplier` and `overrides` entries, each with `upstream`, `model`, `input`, `output`, `cache_read` and `cache_write`. An upstream is the provider where inference goes.

```yaml
pricing:
  multiplier: 0.85
  overrides:
    - { upstream: anthropic, model: claude-sonnet-4-6, input: 3.30, output: 16.50, cache_read: 0.33, cache_write: 4.125 }
```

Those rates are placeholders, not real contract prices, so Rafael substitutes his own. The block requires either an `admin:` block or a `managed:` policy. With `managed:`, the same rates also go to signed-in clients.